Some events in the Claude Compliance API Activity Feed happen while a person has not yet finished signing in, such as `sso_login_initiated`. For these, the `actor` object, which describes who performed the activity, reports the email under `unauthenticated_email_address` along with `user_agent` and `ip_address`. To recognize pre-sign-in actions of this kind, check whether `actor.type` equals `unauthenticated_user_actor`.